**Having Claude fix or toggle an MCP server in a Code session**

When an organization-provided MCP server fails during a Code session, Claude can reconnect it, and it can also check which servers are working or switch one on or off on the user's behalf. Switching is preceded by a question to the user in any mode other than **Auto mode** and bypass permissions mode. These abilities need Claude Desktop on 3P at version 20.24353.0 or later and apply to servers configured in `managedMcpServers`.